**Q: Dual-stack cluster. Which value turns on IPv6 outbound for Claude Managed Agents sandboxes?**

There isn't one. The `cma-sandboxes` Helm chart closes IPv6 egress from sandboxes entirely and has no setting that opens it.

The reason lies in how the chart keeps sandboxes away from your infrastructure. In the default `egress.mode: publicInternet`, the `cma-sandbox-internet` policy allows outbound IPv4 traffic except for a list of excluded ranges such as 10/8, 172.16/12 and 192.168/16. A cluster's IPv6 ranges are usually global addresses, which no fixed except list can name. Commands your agents run inside the sandbox can therefore reach outside hosts only over IPv4.